**Two attribute names to avoid when handling downloaded files**

When saving a file that a Skill generated, or reporting how large it is, a Python developer might reach for `.content` on the download and `size` on the metadata. The Claude Skills Cookbook in anthropics/claude-cookbooks warns against both for the Files API. To get the bytes of a downloaded file, call the `.read()` method. To get the byte count from file metadata, use the `size_bytes` attribute.

```python
f.write(content.read())  # Use .read() not .content
print(f"Filename: {info.filename}, Size: {info.size_bytes} bytes")  # Use size_bytes not size
```